Having a person approve every change is easy to keep up with when people write every line, Anthropic observed in November 2026, but many developers now build with agents. On Anthropic's own Claude Code team, most code is written by Claude, and the team wanted the steps after a pull request is opened to match that pace. Shipping code at the speed teams write it is the aim Anthropic gave for the product it built, Claude Ship.